# Decision guide for owners: enable Claude in Academy now, keep it off, or wait

Claude in Academy is the Team and Enterprise organization setting that lets users work with Claude inside Claude Academy lessons. Owners and Primary Owners control it, and they have three options.

**Enable it early.** Find Claude in Academy, click the toggle, and choose "Enable now."

**Keep it off.** Click the toggle and choose "Keep disabled" before December 10, 2026. A choice that an Owner or Primary Owner has already made, in either direction, survives that date.

**Do nothing.** Starting December 10, 2026, the setting switches on by default for organizations that never chose, even when it displays as off beforehand. Two groups are exempt and remain off until an Owner or Primary Owner enables the setting: organizations using customer-managed encryption keys (CMEK), and K-12 organizations with FERPA protections.

The decision is reversible, because owners can change the setting at any time. Each change is recorded by the Compliance API.

Two considerations usually inform the choice:

- **Cost.** No separate charge applies, and seats are neither added nor consumed. Each question counts toward the asker's normal Claude usage just as a chat message does. Usage-based Enterprise plans bill questions as usage, like chat. On Team and seat-based Enterprise plans, existing monthly spend limits apply if usage credits are turned on.
- **Data.** Questions and answers stay out of chat history in both Claude Academy and Claude, are not added to memory, and are not used for model training. They are retained for a limited time for safety.

These options don't apply to organizations with a HIPAA-ready configuration or those running Claude through their own cloud provider, since the feature isn't available to them.